**Reminding an agent about formatting without a turn-scoped message**

A report-writing agent on the Claude API needs an occasional note about table layout after a lookup, and its deployment lacks beta `mid-conversation-system-clear-at-2026-08-21`. The note can travel in the user message that returns the lookup's output, as the last element. Notes from previous rounds are left as sent: models with preserved thinking, for example Opus 5.5+ and Claude Mythos 5.1, follow the latest one, and changing sent history costs subsequent reasoning. With Sonnet 5.5, attaching a note to each tool result is to be avoided. The form is a `text` block following the `tool_result` blocks.